**How does the Zoom plugin's RTMS recording example work out the size of the silence it inserts into audio gaps?**

Three constants define the audio format in that example from the partner-built Zoom plugin's RTMS skill (anthropics/knowledge-work-plugins): `SAMPLE_RATE = 16000`, `BYTES_PER_SAMPLE = 2` for 16-bit audio, and `MS_PER_FRAME = 20`. The `generateSilentFrame(durationMs)` function converts a duration into a sample count with `SAMPLE_RATE * durationMs / 1000`, then returns a buffer of that many samples times two bytes, made with `Buffer.alloc`, as the silence. A 20 ms frame therefore comes to 320 samples, or 640 bytes.

```javascript
const SAMPLE_RATE = 16000;
const BYTES_PER_SAMPLE = 2; // 16-bit
const MS_PER_FRAME = 20;

function generateSilentFrame(durationMs) {
  const samples = SAMPLE_RATE * durationMs / 1000;
  return Buffer.alloc(samples * BYTES_PER_SAMPLE);
}
```